**Going back to an earlier step while submitting a connector**

A connector author who reaches Review and submit can return to Connection, Tools, Listing, Use cases, Company, Authentication, Data handling, Test & launch, or Compliance and find the entries intact, as long as the browser session is the same. The browser saves progress automatically between steps. This ten-step flow for submitting a remote MCP server to the Claude Connectors Directory is the developer portal, found at claude.ai/directory/manage.